A screenwriting assistant streams Claude's text into an editor as it is generated. Its developer set up automatic resending to a backup model and then deleted the app's own code for declined requests, reasoning that a refusal could only appear after every backup had been tried. Later a streamed request ended in a refusal while an unused backup model was still available.

This is possible behavior for the Anthropic SDK's refusal-fallback middleware. When registered, that middleware sends a `client.beta.messages` request again to a fallback model after Claude declines it with `stop_reason: "refusal"`. Streaming requests carry an exception: the middleware can return the refusal to your code without sending the request again, even when a fallback model remains.

The developer should restore the handling. The streaming path needs to check for `stop_reason: "refusal"` and decide what the editor shows the writer in that case.